Before a review with her director, a solutions engineer named Hana puts together a quick prototype of shared browsing. It has a single login and a single button, and whoever clicks it is simply "the user." She wonders whether that is enough to show.

It falls short, according to the zoom-cobrowse-sdk skill in the partner-built Zoom plugin (anthropics/knowledge-work-plugins). The skill states: "If a demo only has one generic "session" user, it is incomplete for real cobrowse operations."

The Zoom Cobrowse SDK has two distinct roles with different integration methods. The customer (`role_type=1`) shares a browser session and starts first, receiving a PIN. The agent (`role_type=2`) is the support person who joins second by entering that PIN. Each role gets its own JWT from the backend. Hana's demo needs a customer page and an agent page that follow this order.